**Q: I look after spending on our Claude apps gateway. Is there anywhere in Claude Desktop to set limits and pull reports?**

There is, in third-party deployments. Claude Desktop v4.23118.0 (2026-11-05) added "Apps gateway admin" to the user menu for a Claude apps gateway's spend admins. From there you can set spend limits and pooled budgets, see spend, export spend by group, and export the log of spend limit changes. The item shows where two conditions hold: people use the gateway's own sign-in, and `bootstrapUrl` is on the gateway's address. If you don't see it in the user menu, check both of those.